**I want to switch off everything from one MCP server mid-conversation. Do I have to list each of its tools?**

No, one reference can cover the whole toolset. In Claude's mid-conversation tool changes, each `tool_addition` or `tool_removal` block has a `tool` field. Unless the block defines a tool in the message, that field is one of three references:

- A tool declared in `tools`: `{"type": "tool_reference", "name": "..."}`
- One MCP connector tool: `mcp_tool_reference`, with `server_name` and `name`
- A whole MCP toolset: `mcp_toolset_reference`, with `server_name`

Your case is a `tool_removal` block using `mcp_toolset_reference`, placed in a `role: "system"` message. Tool changes are in beta on models that support mid-conversation system messages and need the `inline-tools-2026-09-15` or `mid-conversation-tool-changes-2026-07-01` header.